A grant writer wants to clear a year of old Claude sessions off her laptop, but she is worried about two long chats that she returns to each funding cycle and keeps pinned. Her organization uses Claude Desktop on third-party (3P), which stores conversations on the device.

The **Storage** window, available in Claude Desktop 3.6556.1 or later, fits the job. In it, users free up disk space that their own sessions use on the device, and pinned sessions are the exception: the window doesn't clear them. Her two pinned chats therefore stay.

She opens the window through **Settings > Desktop app**, with **Manage** next to **Storage**, or by entering `/storage` in the message box in the Claude or Code tab. Users can't undo deletions made in this window, so before she clears anything, she pins any other chat that she wants to keep.